A Claude connector gives Claude access to a tool that a team already uses, such as a legal department's document system. With it in place, Claude can locate and read the agreements it needs, so nobody has to download files and upload them to a chat first. For legal work, the recommended order is to connect the document system first and then the place where signed agreements are stored.